**I pay for Claude Pro through my iPhone. Billing stops on its own once the Enterprise domain claim closes my personal account, yes?**

No. Anthropic can't directly cancel or refund a Pro, Max, or Ultra plan purchased through the Apple App Store. Unless you cancel it, Apple will keep charging you even though your personal Claude account has been closed by your organization's Claude Enterprise domain claim.

Cancel it through your Apple ID settings:

1. Open the Settings app on your iPhone or iPad.
2. Tap your name at the top, then tap "Subscriptions."
3. Find your Claude subscription and tap "Cancel Subscription."